**Q: I saw something called "vibe coding block" in the Softr connector's tools. What is that grouped with, and what else does Claude use to build apps?**

That phrase appears in the names of the code-block tools of the Softr connector for Claude: `create_vibe_coding_block`, `connect_vibe_coding_block_data_source` and `disconnect_vibe_coding_block_data_source`. The connector lets Claude extend any page of a Softr app with a custom code block that it writes. Its other application tools include `create_application` and `create_page`, plus `add_application_user`, `configure_application_sign_up` and `configure_application_email_sender`. By their names, those cover creating the app and its pages, adding users, setting up sign-up and configuring the email sender.